A user of the claude-api skill's lite eval report might request a trend chart, a diff on the page or a dashboard. The request is met with an additional page next to `report.html`, and the original deliverable stays as it is. Rules for such pages come from "Pages beyond `report.html`" in `shared/evals/report/SCHEMA.md`. The same file is the field reference for results stored in another shape, though a custom adapter is a full-viewer feature.